Suppose a second agent leaves a cautionary note, and the agent doing the work stops there with the task incomplete, as though the note were a rule. Or suppose the agent pauses because one step would have a small side effect. Both patterns can occur with Claude Opus 5.6 in agentic work, where the model sometimes applies more caution than the developer needs. Pauses of this kind are called unnecessary check-ins, and they show up as an agent that asks for permission too often or leaves work undone out of caution.